A red-teamer is preparing a conference talk and wants to show the jailbreak he reported to Anthropic months ago, reasoning that it has since been fixed. As a participant in Anthropic's Model Safety Bug Bounty Program, he cannot do that on his own decision. Jailbreaks and vulnerabilities, even resolved ones, may not be disclosed outside the Program without Anthropic's express consent. Without express permission he also may not disclose the testing question set, details about the classifiers and safety mitigations, information about the models being tested, the identity of other participants, or any other Program information that is not expressly permitted. In his talk he may say that the Program exists and that he was a selected participant. Showing the jailbreak itself requires getting Anthropic's consent first.